**Q: We want QA to look at a plugin build before employees get it. In the Claude Enterprise Plugins API, what controls whether an upload is held back?**

The plugin's pin controls it. A pinned plugin, shown by `served_version_pinned: true`, is fixed to a chosen version. When you send files to `POST /v1/organizations/plugins/{plugin_id}/versions`, the new version is stored but not served until someone chooses it, for example by setting `served_version_id`. That is the behavior your QA step needs.

Without a pin, the upload normally becomes the served version the moment it is stored. If content scanning is on, members can lose the plugin as a result.

Setting `served_version_id` to the version already served pins an unpinned plugin. A pin cannot be removed through the API or in claude.ai.